A school district's IT lead, Ferran, has approved a short list of add-ons for Claude Desktop and plans to tell the superintendent that nothing else can run on the office computers. That promise goes further than his setup supports.

He has turned on the desktop extension allowlist, which on Team and Enterprise plans limits the desktop extensions (local MCP servers) that members can install. The allowlist shouldn't be the only thing controlling what runs on a computer. It also gives no protection against a person who tampers with local MCP file contents after an extension is installed.

For machines where extensions must be off, Ferran sets a device key, a setting that his device management tool installs on the computer and that applies whichever account signs in. Setting `isDesktopExtensionEnabled` to `false` stops installed extensions from loading and prevents members from installing new ones.